**Q: Our clinic just picked up a FEHA matter and the client has a right-to-sue notice. What range will the legal-clinic plugin check my lawsuit deadline against?**

About 1 year from the right-to-sue notice. The California plausibility bands in the legal-clinic plugin, from Anthropic's claude-for-legal repository, have a row for a right-to-sue lawsuit under California's Fair Employment and Housing Act (FEHA), and the triggering event is the notice from the Civil Rights Department (CRD). The row cites Gov. Code § 12965 and cautions that older accrual rules may apply pre-amendment.

You still compute the date yourself. The `/legal-clinic:deadlines --add` flow flags an entry for re-check if it falls outside the range, and the range is a plausibility window rather than a holding.